**`/login` and the HIPAA status in Claude Code**

`/login` lets a Claude Code developer sign in to a different organization, but it doesn't clear HIPAA restrictions. If Claude Code was running under a Claude Enterprise organization with the HIPAA configuration applied (the unified one or the earlier one), the HIPAA status lasts until Claude Code restarts. Restrictions such as the unavailable WebFetch tool therefore remain in place after the switch.